**We want to call the Claude Tag API. I'm assuming our Primary Owner has to make the key for us in claude.ai. Right?**

That's correct. For the Claude Tag API, which manages Claude Tag's Slack settings from code and is in beta for Claude Enterprise, your organization's Primary Owner creates an Admin API key in claude.ai. The key is given one of two scopes, which set what it is permitted to do: `read:claude_tag` or `write:claude_tag`. Those names line up with the two things the API does, which are reading Claude Tag settings and changing them on Slack channels and workspaces. Ask your Primary Owner for the scope your integration calls for.